A hospital group's IT department runs a facilities-ticket triage bot in a safeguarded workspace. A colleague proposes reusing that workspace for a new tool that drafts discharge summaries from patient charts, reasoning that the most protected workspace must suit the most sensitive data.

The reasoning fails here. The workspace uses Enterprise Frontier Safeguards (EFS, in beta) on Claude Models on Google Cloud (Anthropic managed). EFS is not a HIPAA-eligible service, and a Business Associate Agreement (BAA) with Anthropic doesn't cover it. Protected health information (PHI), such as those charts, must not be sent to any workspace that uses EFS.

A second workspace beside the first isn't the answer either. Workloads with PHI belong in a separate organization with HIPAA readiness turned on, and HIPAA readiness needs a BAA with Anthropic. The discharge tool goes in that organization.